Priya is training two new quality technicians and wants a simple checklist for what a defect report must contain, and in what order.

Anthropic's Claude for Manufacturing plugin has one in its `ncr-writeup` skill, which writes nonconformance reports (NCRs). According to the skill, an NCR has to answer four questions, taken in order because each depends on the last:

1. What was found: the observed condition, measured where possible.
2. Against which requirement: cited to a document and a locator.
3. How many parts: rarely just the one somebody found.
4. Where they physically are: this is containment.

The skill is built around that sequence, so Claude captures the finding before citing a requirement, cites the requirement before scoping the quantity, and scopes the quantity before locating parts. Priya's technicians can follow the same order.